**The three groups of Claude API tools**

Tools in the Claude API come in three groups. Your own tools are the ones you define: you write the schema, and your application runs each call. Anthropic-schema client tools, such as the bash tool, use a schema that Anthropic publishes, while your application still performs every call. Server tools, such as the web search tool, run on Anthropic's infrastructure and need no handler code in your application.